Building a presentation "just by describing what you need" is the main use that one Claude marketplace listing claims for its plugin. By that listing's account, five kinds of element go into the resulting deck (slides, text, shapes, themes and layouts), and the user stays in the chat throughout. The plugin making this claim is Zoho Show, which links Claude to the Zoho Show service.